**Detecting failure or the end of async pagination in Java**

Code that pages asynchronously through Claude API message batches often needs to know whether the run finished or failed. The Anthropic Java SDK offers two ways. One uses futures, and a non-null `error` signals failure:

```java
CompletableFuture<BatchListPageAsync> pageFuture = client.async().messages().batches().list();

pageFuture.thenAccept(page -> page.autoPager()
    .subscribe(batch -> {
        System.out.println(batch);
    })
    .onCompleteFuture()
    .whenComplete((unused, error) -> {
        if (error != null) {
            throw new RuntimeException(error);
        } else {
            System.out.println("No more!");
        }
    }));
```

The other gives `subscribe` an object overriding `onNext(MessageBatch batch)` and `onComplete(Optional<Throwable> error)`, which is an `AsyncStreamResponse.Handler<>`.